Does the reason for a refusal alter what a continued Claude turn costs? Not when the refusal arrives after the API has started replaying the block that the pause left incomplete. At that point the request is charged for its input plus whatever new output was generated, and every refusal category is treated alike. The charge uses the rates for a refusal partway through the response, as defined for resuming requests in Resumable Messages (beta).